One memory tool in Claude Managed Agents on Amazon Bedrock can depart from the `default_config` setting in two respects: whether it is available to Claude, and which permission policy applies to it. Availability is controlled by `enabled`, an optional boolean that also accepts null. The policy is controlled by `permission_policy`, which is likewise optional and accepts null. Both fields override `default_config`, and both belong to the per-tool override object `BetaManagedAgentsMemoryToolConfigParams`.